While planning the launch of a recipe-tagging backend for grocery sites, a project lead added two tickets to the board: one to run an eligibility check, another to record the outcome as a mark. She wants to know whether either belongs in the sprint.

That depends on the path her team takes for Enterprise Frontier Safeguards (EFS) on Claude Platform. Her team answers No to the question about its end users and holds its own key and bucket, so it qualifies for the whole-application path, in which one user profile covers the entire application. On this path, the eligibility check is skipped, and so is the eligibility mark. Both tickets can be closed. The work that remains is getting the user profile approved, sending its ID with each request, and verifying the setup with test requests.